`authorization_pending` is an error that Zoom's token endpoint returns during Device Authorization Flow polling when the user has not yet authorized the app. The device should keep polling at its current interval. In the partner-built Zoom plugin's example (anthropics/knowledge-work-plugins), the error code is read from `error.response?.data?.error`, and `setTimeout` schedules the `poll` function again after `currentInterval` milliseconds:

```javascript
const errorCode = error.response?.data?.error;

if (errorCode === 'authorization_pending') {
  // User hasn't authorized yet, keep polling
  setTimeout(poll, currentInterval);
}
```